A backend developer lets Claude write and run code that calls her company's tools, and her app shows users the first piece of each final reply. Users see raw program output where she expected a written answer.

Her setup is Programmatic Tool Calling (PTC) on the Claude API, in which Claude's code invokes tools inside the Code Execution environment. The Claude Cookbook's Python tutorial on PTC, published November 24, 2025 and run with `claude-sonnet-4-6`, shows why she should inspect every content block. The agent's final response had the stop reason `end_turn` and held two blocks. Block 1 was a Code Execution Result, marked as a success with exit code 0, carrying the stdout (printed output) of Claude's code. Block 2 was a text block containing Claude's summary. In that run, the prose written for a reader came second, after the execution result.